**Q: If I switch sandboxing on for the whole org, can't a developer just set it back to `false` in their own Claude Code settings?**

Not for that key. When managed settings (the policy an administrator delivers to the organization's computers) set `sandbox.enabled` to `true`, Claude Code turns on Bash sandboxing and takes the managed value over whatever value a developer sets.

```json
{
  "sandbox": {
    "enabled": true
  }
}
```

The key has limits, though. Developers can still exclude commands from the sandbox with `excludedCommands`, and some tools and commands run unsandboxed under your policy. If your policy has no `failIfUnavailable` key, Claude Code also runs Bash commands unsandboxed when sandboxing fails its startup check.